Diffit, a plugin in the Claude marketplace on claude.com, provides two things according to its listing: quality supplemental resources for the classroom and differentiation support. The listing puts no limit on subject matter, saying that both are available "for any topic, skill or standard." This description of scope and quality is the listing's own claim about what Diffit offers to people who request materials through Claude.